The owner of a real-estate listing writer built on the Claude API has booked a week to lower its running cost. Her schedule: Monday through Thursday, score several current Claude models at different effort levels on her eval (a fixed set of scored test listings), then tidy the three-year-old prompt on Friday.

Friday's job belongs on Monday. In an eval-driven cost-reduction search, the existing prompt and request configuration are audited before the model × effort search begins. Dated prompt content and legacy request parameters corrupt every later comparison, so four days of scores gathered under the old prompt would be unreliable.

The audit is cheap, it runs once, and it removes noise from everything measured afterward. She should check caching health first, audit the prompt and parameters second, and only then record any measurement she intends to keep.